**Porting notes: from a Python prototype to raw HTTP**

A team prototyped its agent memory tooling with the Python SDK and now rebuilds it in a service that sends plain HTTP requests. The feature is Claude Managed Agents memory stores, workspace-scoped collections of text files (memories) whose changes are captured as snapshots (memory versions).

The first difference is the beta header. Memory stores are in public beta under `agent-memory-2026-07-22`, which the SDK applied automatically and the new service must supply. Sending `managed-agents-2026-04-01` together with it on a memory store request returns a 400.

All routes share the base path `/v1/memory_stores`:

| Need | Request |
| --- | --- |
| Create a store | `POST /v1/memory_stores` |
| Archive a store | `POST /v1/memory_stores/{memory_store_id}/archive` |
| List its memories | `GET /v1/memory_stores/{memory_store_id}/memories` |
| Address one memory | `POST /v1/memory_stores/{memory_store_id}/memories/{memory_id}` |
| List versions | `GET /v1/memory_stores/{memory_store_id}/memory_versions` |
| Redact a version | `POST /v1/memory_stores/{memory_store_id}/memory_versions/{version_id}/redact` |

Note the nesting. Versions hang off the store, not off an individual memory. The prototype's history report already reflected that, because it passed the store ID first and selected the memory with a filter:

```python
for v in client.beta.memory_stores.memory_versions.list(store.id, memory_id=mem.id):
    print(f"{v.id}: {v.operation}")
```

The HTTP port therefore calls the `memory_versions` route of the store and filters by `memory_id`.

Two operations need care in testing. Archiving cannot be undone, and an archived store rejects new memory writes and cannot be attached to new sessions. Redacting scrubs a version's content, so run both against a throwaway store.

For one-off administration, the team does not need to extend the service at all, since the `ant` CLI offers `ant beta:memory-stores ...` commands.